Two documents at a nonprofit disagree: an older one asks for a formal tone, and a newer one from the fundraising team asks for a casual tone. The grants writer wants to know which will prevail.

The discover-brand source ranking in Tribe AI's Brand Voice plugin for Claude Cowork has a rule for this. When two brand sources conflict, the more recent one wins unless the older one is explicitly marked as the "official" guide. If the formal document carries that marking, it holds; otherwise the casual one does. The ranking also tells Claude to always prefer the most recent version of any document, to weight the newest heavily when several cover the same topic, and to flag in the discovery report any source older than 12 months that is not AUTHORITATIVE, the category for official, approved brand documentation.